`references/environment-variables.md` is a reference file of the zoom-cobrowse-sdk skill, which is part of the partner-built Zoom plugin in the anthropics/knowledge-work-plugins repository on GitHub. The skill is a background reference for collaborative browsing on the web with the Zoom Cobrowse SDK, and its `SKILL.md` sends readers to this file for environment variables. According to the skill, the file gives standardized `.env` keys and explains where each value can be found.